# Troubleshooting: the result isn't the job you meant

These entries apply to the Claude Small Business plugin (Pro, Max, Ultra, Team or Enterprise plans, web or desktop app). Each skill in it follows instructions for one task, so a neighboring skill gives a different output. To choose one yourself, type `/` and pick it from the list.

**I wanted a 1099 list and got a close packet.** Close packets come from `month-end-prep`, which reconciles the books against payment processors and flags what's off. Year-end 1099 lists and quarterly estimated tax calculations belong to `tax-season-organizer`, which formats them for your accountant.

**My leads were ranked, but the new inquiry has no reply.** Ranking is the work of `lead-triage`: it scores engagement, fit and urgency and writes call cards with talking points, and `/call-list` runs it to select today's calls. Both use Apollo, Clay, Gmail, Google Calendar and HubSpot. Replies with real meeting times come from `speed-to-lead`, which also flags hot leads. The `/speed-to-lead` command covers nights and weekends and updates the CRM, adding `outreach-composer` and `crm-autopilot` to the skill.

**The email is about an existing order.** Use `ticket-deflector`. It pulls up the customer's order and history from tools such as Shopify, Stripe, HubSpot or Zoho Desk and drafts a fitting reply.

**My ad platform isn't covered.** TikTok Ads is the ad platform that `ad-manager` lists, alongside Canva, HubSpot, Intuit QuickBooks, Shopify and Square. Reach other ad platforms via `build-connector`.

**Ad changes were suggested but not applied.** That is expected, because `ad-manager` makes changes once you say yes.